Owen, the sole administrator at an architecture practice, already prepared one add-in file for Claude in Excel, PowerPoint, and Word on Microsoft Foundry. Partners now want Claude in their mail as well, and he tried pasting mail settings into the same file.

That approach can't work. Claude for Outlook requires its own manifest, the file an admin uploads to deploy the add-in, because Microsoft uses a different add-in schema for mail applications. The two cannot be combined into one file. Owen should tell the Claude for Microsoft 365 setup wizard that he is deploying to Outlook. The wizard then generates `manifest-outlook.xml` alongside `manifest.xml`. In the Microsoft 365 Admin Center, he uploads each file as its own custom app: `manifest.xml` for Excel, PowerPoint, and Word, and `manifest-outlook.xml` for Outlook.